`addExtensionsToADevice` and `deleteExtensionFromADevice` are the Zoom Phone API operations that link an entity to a device and remove that link. The first is a POST request summarized as "Assign an entity to a device". The second is a DELETE request summarized as "Unassign an entity from the device", and its path carries an `extensionId` after the `deviceId`. The Zoom plugin in Anthropic's knowledge-work-plugins repository lists both in its Phone reference.

```
POST   /phone/devices/{deviceId}/extensions
DELETE /phone/devices/{deviceId}/extensions/{extensionId}
```